**I've used Claude Desktop over SSH on a few machines. Can I log those sign-ins out myself, or do I have to bug an admin?**

You can do it yourself. Every member can log out of their own sign-ins at claude.ai under **Settings > Account**. Look for the entries named **Claude desktop app**, which is the name that Claude Desktop's sign-ins carry there.

This is useful because, with a Claude account, a sign-in behind a Desktop SSH session (one that runs Claude Code on a remote machine) can last up to 30 days. An admin has separate ways to end all of a member's sign-ins to the organization, but logging out your own needs only your account settings.